**Recovering from a gap in MCP events without reconnecting**

A gap in an MCP event subscription, where delivery starts later than the position the client asked for, calls for no reconnect and no new subscription. Recovery happens on the server side: it moves to a point in the stream that it can still serve and keeps going from there. SEP-3415, the Events extension created 2026-10-05, has the server report this in two fields sent together. One is a fresh `cursor`, the opaque string holding the new position, and the other is `truncated: true`.